**Q: Do Description and Discernment break down into separate categories I need to memorize? Trying to keep my notes short.**

One set of three covers both. In the AI Fluency Framework, taught in Claude Academy's "AI Fluency: Framework Foundations" course, Description and Discernment each have the same parts: Product, Process and Performance.

- **Product** is the output. You describe what you want, then evaluate what you got.
- **Process** is the approach. You guide how Claude should tackle the task, then assess how it did so.
- **Performance** is the collaborative behavior. You say how Claude should engage with you, then consider whether its behavior is most helpful for your need.

Pairing the two skills with the three parts gives six terms, from Product Description through Performance Discernment.